**Lab exercise: send a thinking request and inspect what comes back (Python SDK, Messages API)**

In this exercise you call Claude Opus 5.6 (`claude-opus-5-6`) with thinking, the feature that gives Claude something like scratch paper. Claude works the problem out first, holds that work separate from its reply, and returns it in thinking blocks placed before the answer.

**Step 1.** Run this script.

```python
import anthropic

client = anthropic.Anthropic()

prompt = (
    "Three painters finish a fence in 8 hours. One leaves after "
    "2 hours. How long does the whole job take?"
)

response = client.messages.create(
    model="claude-opus-5-6",
    max_tokens=16000,
    thinking={"type": "adaptive"},
    messages=[{"role": "user", "content": prompt}],
)

for block in response.content:
    if block.type == "text":
        print(block.text)
```

**Step 2.** Note why the loop tests `block.type`. The answer is not guaranteed to be the first item in `response.content`, so the script selects blocks by type and ignores their position.

**Step 3.** Print `response.content` whole. If Claude Opus 5.6 thought about the question, you will see a block with `"type": "thinking"`, `"thinking": ""` and a `signature`, and after it a `"type": "text"` block. The blank string is the expected result, because thinking text is hidden by default.

**Step 4.** Look at the `signature`. It is an encrypted copy of the full thinking, which Claude can pick up in a later turn. The readable part of the block holds a summary or nothing, and the raw thinking never appears there.

**Step 5.** Before you change `max_tokens`, answer this: what must the number cover? Thinking counts toward `max_tokens`, so the limit has to fit the reasoning together with the reply, even when the reply is two sentences long.